A freelance programmer is tired of AI help that only suggests code and leaves her to run it and check it herself. She wants something that works on the whole project with her. JetBrains launched such a tool in January 2025: Junie, its coding agent. According to Anthropic's customer case study, Junie is designed to handle tasks of any complexity for developers. It works within JetBrains' integrated development environments (IDEs), where it acts as a collaborator in a project, which JetBrains proposed as a new way of working with AI tools. Coupled with the IDE, Junie can propose solutions for a task, run and test the code, and explore the entire project. It uses multiple AI models, and JetBrains depends on Claude for complex coding challenges.